**`view_range: [start, end]` with examples**

`view_range` narrows a `view` call of Claude's text editor tool (`str_replace_based_edit_tool`, Claude Messages API) to part of a file. It is optional and consists of two integers, the start line and the end line, with the first line of the file numbered 1.

```json
{"command": "view", "path": "primes.py", "view_range": [16, 22]}
```

Changing the range to `[24, -1]` reads from line 24 to the end of the file. The parameter applies only to files, not to directories.